A script in an agent's sandbox may reach the Claude API successfully and still be on borrowed time. Before December 14, 2026, the API accepts many calls that it otherwise rejects when they come from sandbox code, and those calls need a new home ahead of that date. Failures are not limited to API keys: access tokens for the Claude API and other Claude credentials can be refused on the same calls. The sandboxes concerned are the `limited` cloud sandboxes of Claude Managed Agents, which is in beta under the `managed-agents-2026-04-01` header.